After adding web search to a travel planning assistant, a developer finds that the response parser throws on a block type it has never seen. The block holds code output, although the request declared only this tool:

```json
{ "type": "web_search_20260318", "name": "web_search" }
```

The block is `code_execution_tool_result`, which carries code execution output in a Claude API response. It can appear when another tool in the request lists code execution in its `allowed_callers`. Web search versions `web_search_20260209` and later do so by default, which includes the version above. These versions support dynamic filtering on Claude 4.6 and later models: Claude writes and executes code to filter search results before they reach the context window. The parser should therefore accept `code_execution_tool_result` as a possible block type, separate from `bash_code_execution_tool_result`.